**Q: I've only ever asked Claude one question at a time. Is there a way to give it a whole job with several steps instead?**

Yes, that is what Claude Cowork is for. Claude Cowork lets you delegate complete, multi-step work to Claude, so the thing you hand over is the entire piece of work and not a single question. Getting ready for a major call is one example: the job involves pulling context from your calendar, Slack, email and past meeting notes, and you can delegate it to Claude in Cowork as one task. Once you have delegated something, you can work alongside Claude when you want to give input, or you can let tasks run on a schedule while you handle other priorities.